**Q: I can open the third-party inference window in Claude Desktop on my work laptop and see all the values, but I can't change anything. What's locking it?**

A managed profile on the device is the cause. When such a profile sets any key other than app-behavior keys, Claude Desktop's in-app configuration window opens in read-only mode and shows the deployed values.

To author a new configuration, use a device without such a profile. The read-only window still has an **Export** menu, which offers **JSON config (redacted)**, a file to import into the Enterprise Admin Console. That option requires Claude Desktop 4.23118.0 or later.